# Worked example: tracing one request through retries in the Anthropic TypeScript SDK

Consider this call, made with a default client from `@anthropic-ai/sdk`:

```typescript
const client = new Anthropic();

const message = await client.messages.create({
  max_tokens: 1024,
  messages: [{ role: "user", content: "Hello, Claude" }],
  model: "claude-opus-5-6"
});
console.log(message._request_id); // req_018EeWyXxfu5pfWkrYcMdjWG
```

**Attempt one** returns 429 Too Many Requests with a `retry-after` header. A 429 is on the SDK's retry list, which also includes connection errors, timeouts, 408 Request Timeout, 409 Conflict and 5xx server errors. The SDK pauses for as long as `retry-after` specifies and tries again.

**Attempt two** returns a 5xx error with no `retry-after` header, so the wait is a short exponential backoff. Had this response carried `x-should-retry: false`, the SDK would have stopped here, since that header (`true` or `false`) takes priority over the status code.

**Attempt three** succeeds. It was the last one available, because the default allows two retries, or three attempts overall.

The returned object has a `_request_id` property, as do the results of most SDK methods. The SDK copies it from the `request-id` response header, and it is the value to quote when reporting a request to Anthropic. It lives on `message` itself, and nested objects such as the blocks in `message.content` do not have it.

A streaming version of the example needs a different lookup. Messages built from a stream carry no `_request_id`, so with a `stream` returned by `client.messages.stream()` you read `stream.request_id`, either in a `text` event handler or after `await stream.finalMessage()`.